**Planning an upgrade of self-hosted Claude Managed Agents. I want to keep the option of going back to our older release, which has no dynamic workflows. Anything that could block that?**

A single workflow run blocks it. Dynamic workflows (beta) let an agent write a script that the server runs in the background, and they are on by default. Once the first run has happened, whether it succeeded or failed, releases that predate dynamic workflows can't start on your database.

From that point, rolling back to such a release means restoring a backup taken before the run, and every change made after that backup is lost. To keep a first run from happening, turn dynamic workflows off in the settings file and apply the change:

```yaml
workflows:
  enabled: false
```